A freelance engineer is building his first bot that listens to Zoom calls, and he is unsure in what order to wire things up. Should he connect first and attach handlers afterwards, or the other way round?

The RTMS AI integration examples in the Zoom plugin (partner-built, in anthropics/knowledge-work-plugins) all follow one skeleton. They import the SDK from `@zoom/rtms`, register a webhook handler, return early when the event is not an RTMS start event, create a client, set parameters and data callbacks, and call `client.join(payload)` last.

```javascript
import rtms from "@zoom/rtms";

const RTMS_EVENTS = ["meeting.rtms_started", "webinar.rtms_started", "session.rtms_started"];

rtms.onWebhookEvent(({ event, payload }) => {
  if (!RTMS_EVENTS.includes(event)) return;

  const client = new rtms.Client();
  // set parameters and data callbacks here

  client.join(payload);
});
```

He fills the middle with calls such as `client.setAudioParams` and `client.onAudioData`, so everything is configured before the join. The Deepgram, AssemblyAI, Whisper and OpenAI examples differ only in that middle part and in their own setup.